Nadia looks after a beekeeping-supplies shop whose product assistant runs on Claude. Three federation resources sit in her Terraform files, and she wants to know which removals she could regret before cutting a pipeline off from the test workspace.

With the Anthropic Terraform provider on Claude Platform, `terraform destroy` treats them differently:

- `anthropic_federation_issuer`: the issuer is archived permanently.
- `anthropic_federation_rule`: the rule is archived permanently.
- `anthropic_federation_rule_workspace`: the rule is disabled in that one workspace.

The third resource matches her goal, because it affects only the test workspace and doesn't archive the rule. She has one setting to check first. If the rule has `applies_to_all_workspaces` set to `true`, it stays enabled in the test workspace even after the destroy, so the pipeline would not be cut off. Separately, a resource with deletion protection on makes `terraform destroy` stop with an error.